Correcting the region or bucket name of a Google Cloud bucket registered for Enterprise Frontier Safeguards (beta) customer-owned storage means starting the registration over. As long as no workspace is using the bucket, you delete Anthropic's record of it, the External Storage, and register again with the new `provider_config` values. A record that was just registered through the Admin API is recognizable by three values: its `type` is `external_storage`, its `setup_template_version` is null, and its `status.type` reads `pending_configuration`.